Drift measured against an IPS (investment policy statement) needs buckets that match the sleeves the IPS names, and those sit at the fund-commitment level. Breaking funds down into underlying constituents, called lookthrough, yields incompatible buckets without any warning and belongs to a separate risk review. For drift, Claude is accordingly told to query with lookthrough off, and to use `direct_owner` as the grouping key since `account` is invalid and errors. These are the Addepar specifics in the portfolio-rebalance-review skill of Anthropic's Claude for Financial Advisors plugin.